**Cutting off the internet without losing the codebase**

A firmware company wants an agent to hunt for unused functions in its repository and compare results with an uploaded spreadsheet. The job needs no outside sites, but the developer fears that blocking the network will also hide the code.

In a Claude Managed Agents (beta) cloud environment, `limited` networking confines the sandbox to the hosts named in `allowed_hosts`. When no other fields are set, no hosts are allowed at all. Files, memory stores and GitHub repositories attached to the session still stay available, so the agent can read both the repository and the spreadsheet. In Python:

```python
environment = client.beta.environments.create(
    name="dead-code-scan",
    config={"type": "cloud", "networking": {"type": "limited"}},
)
```

If the job grows, setting `allow_package_managers` or `allow_mcp_servers` to `true` opens additional access beyond `allowed_hosts`. The first covers public package registries and code hosts, and the second covers MCP server endpoints configured on the agent.